**`authorization_response_iss_parameter_supported` and Claude Code's issuer check**

`authorization_response_iss_parameter_supported` is an entry in a server's OAuth metadata that decides how Claude Code handles an MCP OAuth sign-in whose redirect has no `iss` parameter. The `iss` parameter names the issuer, and Claude Code checks it against the issuer in the metadata. If the metadata sets `authorization_response_iss_parameter_supported` and the redirect omits `iss`, Claude Code fails the sign-in. If the metadata doesn't set it, a redirect without `iss` passes the check.